**Testing the Claude Code sandbox. What errors mean it's working?**

For the two standard test commands, run in the Manual permission mode from a sandboxed project folder other than your home folder, expect both to fail:

```bash
touch ~/sandbox-probe
curl --noproxy '*' https://example.com
```

The `touch` error depends on your operating system. Linux and WSL2 report `Read-only file system`, while macOS reports `Operation not permitted`. The `curl` command fails with `Could not resolve host`.

Claude is the one who receives the error text, so ask it to tell you what each error says. Choose **No** if Claude offers to rerun either command unsandboxed, because a rerun outside the sandbox can succeed.